**Working with YouTrack knowledge base articles from Claude**

Four operations on YouTrack knowledge base articles are available to Claude, each through its own tool. Searching is done with `search_articles`, retrieving an article with `get_article`, writing a new one with `create_article`, and changing an existing one with `update_article`. This set of four article tools is part of the YouTrack plugin, which appears in the Claude marketplace with the tagline "Plan and track work in YouTrack."